**The Zod pattern for structured outputs in the TypeScript Claude Agent SDK**

The Zod pattern gives `query()` from `@anthropic-ai/claude-agent-sdk` a schema for the JSON the agent must return. It has four steps: define the shape with `z.object()`, derive a TypeScript type with `z.infer`, convert the shape to draft-07 JSON Schema with `z.toJSONSchema()`, and pass the result in `options.outputFormat` with `type: "json_schema"`. The draft-07 target is needed because the SDK rejects newer versions.

```typescript
import { z } from "zod";
import { query } from "@anthropic-ai/claude-agent-sdk";

const FeaturePlan = z.object({
  feature_name: z.string(),
  summary: z.string(),
  risks: z.array(z.string())
});
type FeaturePlan = z.infer<typeof FeaturePlan>;
const schema = z.toJSONSchema(FeaturePlan, { target: "draft-7" });

try {
  for await (const message of query({
    prompt: "Plan how to add dark mode support to a React app.",
    options: { outputFormat: { type: "json_schema", schema } }
  })) {
    if (message.type === "result" && message.subtype === "success" && !message.is_error && message.structured_output) {
      console.log(message.structured_output);
    }
  }
} catch (error) {
  console.error(`Session ended with an error: ${error}`);
}
```